Server-side fallback runs on two platforms, with beta status on each: the Claude API and Claude Models on Google Cloud (Anthropic managed). The feature retries a request on another model after a safety classifier refuses it. Ten models support it:

- Opus: `claude-opus-5`, `claude-opus-5-5`, `claude-opus-5-6`
- Sonnet: `claude-sonnet-5-5`, `claude-sonnet-5-6`
- Fable: `claude-fable-5`, `claude-fable-5-1`, `claude-fable-5-2`
- Mythos: `claude-mythos-5-1`, `claude-mythos-5-2`